**An `errored` result for a batched async request**

When a request inside a batch comes back as `errored`, check whether it declares the wait tool or contains `status`. Either is enough to produce that outcome on the Claude API. Both come from async tools, which let a tool call stay running while the conversation continues, and that feature can't be combined with batch processing.